Local session `page` tokens in Anthropic's Compliance API have time constraints. A walk is one pass through the pages. On the local session messages endpoint, a walk's tokens expire 24 hours after its first page, so the client finishes or resumes inside that window, or restarts without the `page` parameter. The local session list still accepts an older token but re-evaluates it against the current retention boundary, which can skip sessions. List walks should also complete within 24 hours.